Seven platforms let you send Claude a plain JSON schema and get a conforming response as a stable capability. On the Amazon side there are Claude Platform on AWS, Amazon Bedrock, and Bedrock's bedrock-runtime variant. Google Cloud contributes two, since Claude Models there come Anthropic managed or Google managed. Microsoft Foundry and the Claude API complete the set that supports structured outputs with a raw JSON schema.